**Goal: vet each tool Claude wants to use before it executes. What has to be switched on?**

Your organization needs the **Validate tool calls** setting on. Inference hooks, which are available only to Claude Enterprise organizations, then send your AI security server (the HTTPS service that returns allow or deny verdicts) a tool call frame. You recognize it by `"type": "tool_call"` at the top level of the JSON body.

The frame is sent whenever a model response contains tool calls, and it arrives before any of those calls runs. Anthropic waits for your server's response, or for the verdict timeout to elapse. Organizations with the setting off aren't sent this frame, so ask your administrator about it if none are arriving.